**What's a Claude Tag Bundle, and is it frozen in read-only mode?**

*Sorry, first month on this. I keep seeing "Bundles" in our Claude Tag setup. We have read-only mode on, so I figure nobody can touch them at all?*

A Claude Tag Bundle gives Claude access to things such as repositories. Read-only mode, the organization setting that limits manual changes in claude.ai and Slack, treats two Bundle actions differently. A person's attempt to attach or detach a Bundle is refused. Editing what a Bundle holds is an exception, and people can still do it with the mode on.

So Bundles aren't fully frozen. If your organization manages them through the Claude Tag API (in beta, Claude Enterprise organizations only), their contents can still differ from what your scripts or Terraform configuration set.